In code review at a mapping-software company, a teammate questions one line of an importer that loads employees' saved Claude instructions: the loop exits as soon as a batch comes back smaller than requested.

That shortcut loses data on the Compliance API's user preferences endpoint, `GET /v1/compliance/organizations/{org_uuid}/user_preferences`, which is in beta, limited to Claude Enterprise organizations and gated by `read:compliance_user_data`. A page can hold fewer results than `limit`, or none at all, while more pages remain.

The correct loop reads `next_page` from each response and sends it back unchanged as the `page` parameter. It stops only when `next_page` is `null`, the same moment that `has_more` is `false`. Page size is set by `limit`, which defaults to 20 and has a maximum of 100, so `limit=100` is the largest batch the importer can request. Any `include_unset` and `user_ids[]` values must stay the same across pages.